**IAM reference: the two actions behind Request higher limits on Claude Platform on AWS**

The **Request higher limits** button on the Claude Console's **Rate limits** page sends its traffic through the AWS gateway, where IAM checks the principal you signed in with. The Admin role in the Console is therefore necessary but not sufficient.

| Action | Purpose | Behavior when missing |
| --- | --- | --- |
| `aws-external-anthropic:ListAccountRateLimitIncreaseRequests` | Displays the button | **Contact sales** appears in its place, and no error is shown |
| `aws-external-anthropic:CreateAccountRateLimitIncreaseRequest` | Submits the request | The form reports an error at sending |

**Scope.** These actions belong to the account, not to a workspace, so the statement that allows them must use `"Resource": "*"`. A statement whose resource is a workspace ARN like this one grants neither:

```text
arn:aws:aws-external-anthropic:us-west-2:123456789012:workspace/wrkspc_01AbCdEf23GhIj
```

Wildcard actions such as `List*` or `Create*` in that statement don't change the outcome.

**Managed policies.** `AnthropicFullAccess` includes both actions. With any other policy, AWS managed ones included, open the policy document and confirm that each action is allowed by a statement on `"Resource": "*"`.

**When permissions aren't the cause.** The same two symptoms appear, even with both actions granted, for organizations with HIPAA readiness enabled, a Zero Data Retention (ZDR) arrangement, or customer-managed encryption keys (CMEK) turned on. Those organizations request higher limits through their Anthropic account representative or Anthropic support.